**Who decides when a paused conversation resumes**

Three events tell an application to send its next request to the Claude beta Messages API after the model has paused for a running tool call: a result has become ready, any `timeout_seconds` given in the model's call input has elapsed, or the `max_wait_seconds` limit the application declared has passed. The application's code has to watch for these events itself, since the API holds nothing open in the meantime. This is how the `wait` tool, declared with `type: "wait_20261101"`, is handled.